During a morning stand-up, a scrum master wants to fix a typo in a ticket title, mark another as started and hand a third to a colleague, all while people are still talking. Opening a full form each time would stall the meeting. The Canopy build plan, the specification for a JIRA-like app in Anthropic's archived riv2025-long-horizon-coding-agent-demo repository, lists quick actions for such small edits. Inline editing fixes the typo: click the issue summary to edit it, then click away to save. A dropdown in the card or row changes the status. Clicking the avatar reassigns the issue. If someone raises new work, a + button in the column headers adds an issue. The plan also calls for keyboard shortcuts throughout the app.